**Q: After a server-side fallback on a message thread, how do I stick with the fallback model for the rest of the chat?**

Start a new thread on that model. A message thread (Messages API beta, header `message-threads-2026-08-12`, which keeps the conversation on the server) holds a single model, so the existing thread can't switch over.

Find the `fallback_message` entry in the response's `usage.iterations` and read the model it names. Then send a create request, meaning the full conversation with `system`, `tools` and `"thread": {"type": "create"}`, with `model` set to that model and without `fallbacks`. Leave `fallbacks` off the later continue requests too: on the Claude API, adding it partway through a thread returns a 400 `thread_fingerprint_mismatch`.